Before announcing a plugin release to a Claude Enterprise organization, confirm that members actually have it. An upload through the Plugins API can be stored without being served, which always happens on a pinned plugin and rarely on an unpinned one. Keep the `id` that the create-version request returned, then call `GET /v1/organizations/plugins/{plugin_id}`. The release is live when that `id` matches the plugin's `served_version_id`.